**Render sites and `ui.render` in Claude Code mods**

A render site is any place in the Claude Code interface where a mod (a plugin with hook code) can draw. A pane, the band above the prompt, and the spinner are examples. Each time Claude Code is about to draw a render site, it fires the `ui.render` event. The mod registers a hook for that event, and the hook's return value says what to draw at the site.

```javascript
on('ui.render', { component: 'Pane' }, async ($, e, next) => {
  const { Text } = $.ui.resolve(e)
  if (e.requestId !== 'hello-tabs') return next(e)
  return Text({ children: ['This is the first tab.'] })
})
```